**Two opposite outcomes when memory can't be provided**

A self-hosted Claude Managed Agents (beta) session with memory stores attached can lose its memory in two ways. With memory support active, a work item lacking the per-session `secret` fails outright instead of running memory-less. With support switched off, the session proceeds, nothing is downloaded or synced, and the system prompt keeps describing stores that aren't there. That second state is safe only where sessions never attach stores. It is selected through the `EnvironmentWorker` sync interval: a negative `MemorySyncInterval` (Go), `memorySyncIntervalMs: null` (TypeScript) or `memory_sync_interval=None` (Python).